**Q: Who is named in the copyright notice on the Claude Code docs, and does it say anything about terms of use?**

The notice names Anthropic PBC. It reads: "© Anthropic PBC. All rights reserved. Use is subject to applicable Anthropic Terms of Service."

Which terms are applicable to your use of Claude Code depends on how you access it. The Commercial Terms of Service (https://www.anthropic.com/legal/commercial-terms) apply to Team, Enterprise, and Claude API users. The Consumer Terms of Service (https://www.anthropic.com/legal/consumer-terms) apply to Free, Pro, Max, and Ultra users. If you use the Claude API directly, or access it through Amazon Bedrock or Google Cloud's Agent Platform, your existing commercial agreement applies to Claude Code usage, unless you and Anthropic have mutually agreed otherwise.